While reviewing setup code for a recipe-import agent, a developer sees that the script creates the agent's cloud workspace with a name and a type but says nothing about which sites it may contact. The author assumed that silence meant a locked-down default.

In Claude Managed Agents (beta), that assumption is unsafe: an environment create request that omits `networking` might get `unrestricted`. Every create request should set `networking`, with type `limited` and only the hosts the agent needs in `allowed_hosts`. The Python fix looks like this:

```python
environment = client.beta.environments.create(
    name="recipe-import",
    config={
        "type": "cloud",
        "networking": {
            "type": "limited",
            "allowed_hosts": ["recipes.example.com"],
        },
    },
)
```

The host list is named `allowedHosts` in Java and PHP and `AllowedHosts` in C# and Go. On Amazon Bedrock, some security settings are unavailable or have other defaults, so those differences need checking first.